For the best retrieval accuracy from Voyage AI embeddings, keep the values unquantized, as single-precision floating-point numbers of 4 bytes (32 bits) each. No extra setting is needed to get that format, because it is what a request returns when no output data type is specified. Its name is `float`, the default for the `output_dtype` parameter. The alternatives, `int8`, `uint8`, `binary`, and `ubinary`, are lower-precision formats that save storage on the models that support them.